If an application is flexible about data residency and wants the most availability and uptime from Claude on Amazon Bedrock's `bedrock-runtime` endpoint, it can let Bedrock pick a region with spare capacity for its requests. That dynamic routing comes without a pricing premium. Of Bedrock's two endpoint types, global and regional, this describes the global endpoint, which is also the recommended one.